**Q: How do I make a Claude Code hook apply to only some tools? I tried `"write"` and I'm not sure about the syntax.**

Use the `matcher` field, which selects tools by name, and watch the capitalization: matchers are case-sensitive, so the Write tool is matched as `"Write"`. Anthropic's hook-development skill in the plugin-dev toolkit shows four forms:

- An exact match names one tool: `"matcher": "Write"`.
- Pipes separate multiple tools: `"matcher": "Read|Write|Edit"`.
- The wildcard covers all tools: `"matcher": "*"`.
- A regex pattern covers a family of names: `"matcher": "mcp__.*__delete.*"` selects all MCP (Model Context Protocol) delete tools.